**Q: What retention period appears in the sample wording of the clinical-trial-protocol skill's FDA template?**

The example text in `FDA-Clinical-Protocol-Template.md`, part of the clinical-trial-protocol skill in Anthropic's anthropics/healthcare repository, offers two alternatives tied to International Conference on Harmonisation (ICH) regions. Study documents should be retained for at least 2 years after the last approval of a marketing application in an ICH region and until no marketing applications are pending or contemplated in an ICH region. Alternatively, they should be retained until at least 2 years have elapsed since clinical development of the study intervention was formally discontinued. If local regulations require a longer period, the documents should be kept longer. This wording is a guide, to be customized for each trial.